The `param.IsOmitted` function takes any value and confirms the presence of an `omitzero` request field in the Anthropic Go SDK, meaning a field whose zero value is left out of the request. That covers `param.Opt[T]` optional primitives, maps, slices, string enums and structs other than `time.Time`. It also covers the `Of`-prefixed variant fields of a request union, so it can tell you whether a given variant is set. The `param` package is `github.com/anthropics/anthropic-sdk-go/v2/packages/param`.

```go
var params anthropic.MessageNewParams
omitted := param.IsOmitted(params.Model)
```